Imagine a company building a chat product and an internal tool, both on the Claude API, that wants each project's API keys kept together and each project's usage tracked. Anthropic's Developer Console gained a feature for this on September 10, 2024. It let developers group API keys and follow usage project by project, and Anthropic named it Workspaces.